Running Kubernetes somewhere other than Google Kubernetes Engine (GKE) doesn't change the sequence of steps for deploying self-hosted Claude Managed Agents. What changes is the set of cluster prerequisites and a few chart values, since GKE is the documented target. On any cluster, you keep your PostgreSQL database separate and put the rest of the stack on the cluster using two Helm charts from the release archive, named `cma-server` and `cma-sandboxes`.